Suppose a plugin entry in a Claude Code `marketplace.json` has `"source": "./plugins/my-first-plugin"`, but no such directory exists under the marketplace root (the directory containing `.claude-plugin/`). Validation with `claude plugin validate` passes anyway. Installing the plugin is what reveals the missing directory, which is one reason to install from your marketplace on your own machine before sharing it. The install fails with `Source path does not exist: <path>`.